Before letting his team rely on an AI for customer replies, an operations director named Kwame wants to know what happens between the request and the finished text. He suspects it might simply write whatever comes first.

The /draft-response skill in Anthropic's customer-support plugin (repository anthropics/knowledge-work-plugins) sets out a workflow of five steps. Claude is told first to understand the context by parsing the user's input. Second, it researches context from available sources such as email and chat. Third, it generates the draft. Fourth, it runs quality checks before presenting that draft. Fifth, it offers iterations, such as a change of tone or length. Kwame can see from this order that writing comes third, after two steps of gathering information, and that a check stands between the draft and the person who asked for it.